# Self-check quiz: Sonnet, Haiku and Opus 4.x models as advisors

These questions cover the Claude API advisor tool (beta). "Executor" means the request's `model`; "advisor" means the `model` in the tool definition. Invalid pairs return a 400.

1. A `claude-opus-4-7` executor currently uses a `claude-opus-4-8` advisor. Can `claude-sonnet-5` replace the advisor? Can `claude-sonnet-5-5`?
2. Which executors accept `claude-sonnet-4-6` as advisor, and which accept `claude-opus-4-6`?
3. A request pairs a `claude-sonnet-5-5` executor with a `claude-opus-4-8` advisor. What happens?
4. You need advice that your code can print. Which `content` type supplies it?

**Answers**

1. Sonnet 5 cannot. It and `claude-haiku-5-5` advise only `claude-haiku-4-5`, `claude-sonnet-4-6`, `claude-sonnet-5`, `claude-haiku-5-5` and `claude-opus-4-6`. Sonnet 5.5 can: it advises those five, `claude-opus-4-7`, `claude-opus-4-8` and itself, though not `claude-sonnet-5-6`, `claude-opus-5-6`, `claude-opus-5-5`, `claude-opus-5` or Fable and Mythos executors.
2. Sonnet 4.6 is accepted by two, `claude-haiku-4-5` and `claude-sonnet-4-6`. Opus 4.6 is accepted by three, those two and `claude-opus-4-6`. These are the narrowest advisors.
3. The API returns a 400. A Sonnet 5.5 executor refuses Opus 4.8, Opus 4.7, Opus 4.6, Sonnet 5 and Sonnet 4.6 advisors. All advisors that it does accept reply with the encrypted `advisor_redacted_result`, so this executor never yields readable advice.
4. The `content` of the `advisor_tool_result` block must be `advisor_result`, whose `text` field holds the advice. Only an advisor that returns plaintext, Claude Opus 4.8 for example, produces it. `claude-opus-4-8` and `claude-opus-4-7` are valid for seven executors only: the five listed first in answer 1, plus `claude-opus-4-7` and `claude-opus-4-8`.